# Design note: an overnight report summarizer on the Claude API

**Workload.** Once a night, a job sends PDF reports, some with scanned charts, to Claude. It needs totals computed from the tables and a short summary of each report. People read the results the next morning.

**Batch API: adopted.** Nobody waits on a response, which is the condition for batching. The job currently runs a tool loop that fetches metadata for each report. We pre-fetch those inputs and flatten the loop into one request. If the eval shows that flattening changes how the model reasons, this decision is reversed. An interactive version with a waiting user would not be batched.

**Files: reduced.** Chart images are downscaled to the size the task needs. Tables and PDFs go through the Files API with code execution, justified here because there are totals to compute. For a report type with nothing to extract or calculate, the sandbox would only add tokens.

**Output: shaped.** The prompt specifies the summary format with an example. `max_tokens` serves as a backstop, and a stop-sequence sentinel, a marker that ends generation, lets the model exit early.

**Prompt cache: one correction.** The report date used to sit in the system prompt, above the cache breakpoint. It is dynamic, so it moves into the user turn. Cache misses among concurrent batch requests are not cache breakers, and we will not chase them. Once the cache reads well, it gets no further changes.

**1-hour TTL for the gap between runs: rejected.** The 1-hour cache TTL, or a keep-alive, addresses gaps that exceed five minutes. A 1-hour TTL does not reach calls that are hours apart, so it cannot carry the cache from one night to the next.